**Claude read a labeled file that should have been blocked**

When Claude opens labeled content that was meant to be off limits, timing is one suspect: a label applied moments ago needs a few minutes, and a change to the blocked list needs 30 minutes. The list is another, since the exact label or sublabel must be on it, and a blocked parent label doesn't block its sublabels. SharePoint and Purview settings are the third, because a label Microsoft doesn't report is one the Microsoft 365 connector can't act on. These checks apply to Microsoft Purview sensitivity label blocking, in beta for Claude Enterprise plans.